**Continuing research on a retired Opus model**

A researcher whose experiments depend on a model that the Claude API stopped serving on August 5, 2026, can request ongoing access by way of the External Researcher Access Program. For other users, the recommendation at the time was to move to Claude Opus 5, because all API requests to the old model fail with an error. The model in question is Claude Opus 4.1, identified as `claude-opus-4-1-20250805`.